**`user.email` and `user.groups` on Claude Desktop and Cowork telemetry**

`user.email` and `user.groups` appear alongside `enduser.id` on telemetry from Claude Desktop and Cowork sessions that are signed in through the Claude apps gateway. `user.groups` holds the comma-separated list of the user's identity provider (IdP) groups. Because terminal sessions carry the same two attributes, one query on either covers terminal, Desktop and Cowork usage. Both require Claude Code v2.1.265 or later on the gateway server, and `user.groups` additionally requires Claude Desktop 1.24012 or later on each developer's machine.